Before letting her staff spend hours on Model Context Protocol (MCP) community groups, an open-source program lead asks whether they will have to campaign for seats or wait on committee appointments to lead one.

They will not. SEP-1302, the MCP proposal created 2025-08-05 that formalized Working Groups and Interest Groups, was designed to add no new elections, appointments or other notions of leadership. It reuses the governance that already existed: community moderators approve the creation of new groups, core maintainers can veto, and maintainership status stays unchanged. The one new notion is the facilitator, an informal shepherd for a group, and because facilitators nominate themselves, the role brings no new governance process.

Her staff can volunteer as facilitators directly. SEP-1302 is Final and preserved as a historical record, so it describes the design as accepted.